`credentials` is the option for passing a Google credentials object when creating the SDK client for Claude Models on Google Cloud (Anthropic managed). The Go SDK doesn't have it. Other SDKs name it as follows:

| SDK | Name |
| --- | --- |
| TypeScript | `googleAuth` |
| C# | `GoogleCloudClientOptions.GoogleCredential` |
| Java | `.googleCredentials()` |
| PHP | `googleCredentials` |
| Ruby | `google_credentials` |
| Rust | `.auth(credentials)` |